One Claude project at a climbing gear maker carries the wrong "sales channel" label, and a developer is asked to correct it. The catch is that an owner retired the whole sales channel category last quarter.

In the Admin API for project tags (beta, header `ce-project-tags-2026-10-09`), that category is an archived tag key. The API won't give a project a new value for an archived key, and it won't add values to that key's list. The one change it still permits is removing the key's value from a project, using `POST https://api.anthropic.com/v1/organizations/apps/projects/{claude_project_id}/tags`.

That leaves two options. The developer can remove the wrong value and leave the project without that tag, or ask an organization owner to restore the key at https://claude.ai/admin-settings/tags and then set the right value.